The `international-expansion` skill, part of the employment-legal plugin in Anthropic's claude-for-legal repository, is not a replacement for Legal, Finance or HR. Its role has four parts. It maps the terrain of an international hire, drafts the right questions for each stakeholder, produces a briefing request that walks outside counsel through the country-specific issues, and creates a tracker that keeps the project moving across sessions.